A company sells a freight-quoting product whose customers reach Claude through different providers: some on Google Cloud, some on Microsoft Foundry, some on AWS, and some directly through Anthropic. The integration team wants to upgrade its request code once and needs to know where the newest request rules apply.

The Claude API is versioned by date, and version `2026-10-21` is available on these platforms:

* The Claude API
* Claude Platform on AWS
* Claude Models on Google Cloud (Anthropic managed)
* Claude Models on Google Cloud (Google managed)
* Microsoft Foundry

Both Google Cloud offerings are covered, whichever company manages them, so the team can plan on `2026-10-21` for all five. Amazon Bedrock is listed separately from Claude Platform on AWS and carries a condition: there, `2026-10-21` is available for Claude 4.7 and later models. Customers running earlier Claude models on Bedrock stay on their current API version.